Set Workspace Rate Limits can be called on the Claude API with curl. The command below posts a `limits` array that sets the workspace override for the `fast_itpmca` limiter type to 0. It sends the API key as a bearer token in the `Authorization` header and uses `anthropic-version: 2026-10-21`.

```bash
curl https://api.anthropic.com/v1/organizations/workspaces/$WORKSPACE_ID/rate_limits/$RATE_LIMIT_ID \
    -H 'Content-Type: application/json' \
    -H 'anthropic-version: 2026-10-21' \
    -H "Authorization: Bearer $ANTHROPIC_API_KEY" \
    -d '{
          "limits": [
            {
              "type": "fast_itpmca",
              "value": 0
            }
          ]
        }'
```